Order matters in the state file behind a hillclimb eval report on Claude Platform: arrays keep their sequence, which is what lets the `variants` array put the baseline first. Two more conventions apply to that file, `state.json`. It is JSON, and its keys use `snake_case` (`best_variant`, `generated_at`). A file following these rules for version 2 of the format declares that version through a top-level key named `schema` with the string `"hillclimb/v2"`.